**Troubleshooting: unexpected content in a Claude chat that uses the Microsoft 365 connector**

These entries cover work or school accounts. The first three assume a Claude Enterprise plan with Microsoft Purview sensitivity label blocking turned on.

**A search returned the name of a blocked file.** Search results omit a blocked item only when Microsoft's search index holds its label. Before that, a search can surface a blocked file's name, or a blocked email's subject, sender, recipients, and date.

**A folder listing shows a blocked file.** This is expected for SharePoint and OneDrive: their folder lists continue to show a blocked file's name, size, modified time, and link. Mail folder lists behave differently and leave out both blocked email and email whose label the connector can't determine.

**Claude read related content that nobody blocked.** Check what kind of content it was. Among files, only Office, PDF, and MP4 types are checked, so text files, images, and archives pass. Also outside the check are Teams messages, meeting transcripts, calendar events, SharePoint pages and lists, quoted text in replies, image and text attachments on an unblocked email, and anything Claude creates. When Claude moves, copies, or deletes a folder, the files within it aren't checked either.

**A colleague on a shared chat saw Microsoft 365 information.** The person who requested the chat sees the connector's tool call results along with Claude's response. Others shared on the chat can't see the tool call results, but they do see Claude's response, which incorporates that data. Members of the organization may also be able to open Microsoft 365 files that Claude gave the requester in the chat.